Magnific's MCP server exposes the AI creative platform's tools so that anyone working in Claude can create Magnific assets without opening the app. Creators are connecting it on their own, and some produce complete videos without leaving Claude. Francisco Castro, VP of Engineering, described one test that asked for a 3D scene with no text primitives available: "Opus decided on its own to generate ten textured 3D models and upload them through the MCP to compose the scene."